**Q: Rolled a Plugin back last week, uploaded a fix via the API today, and members still see the old version. Bug?**

That is expected behavior. Calling Update Plugin (`POST /v1/organizations/plugins/{plugin_id}`) in the Claude Enterprise Plugins API pins the served version, meaning the version members receive. From then on, anything you upload through the Plugins API is kept as a stored version but does not replace what is served. To ship your fix, call Update Plugin again and pass the new version's ID as `served_version_id`.

One exception applies: the pin blocks uploads made through this API, while a version coming from claude.ai might still change what members are served.